An airport lounge kiosk answers travelers who have minutes to spare, using live information from the web. Its developer, whose company uses Microsoft Foundry, plans to speed things up by flipping a flag on the existing Claude Opus 5.5 entry in the settings of a self-hosted Claude Managed Agents server.

The web side is covered: with `inference.provider` set to `foundry`, `web_search` and `web_fetch` are supported after web tools are turned on, and async tools are available too.

The flag is the mistake. Setting `fast_supported` on the standard `claude-opus-5-5` model makes every turn fail for agents that request fast mode. Foundry offers fast mode as a separate model, `claude-opus-5-5-fast` for Claude Opus 5.5. Every request sent to that model runs in fast mode and costs more than the standard price, so the kiosk agent should use it only if that price is acceptable.